Buyer hours spent per sourcing event and elapsed time from trigger to issued RFQ are the measures for supplier quoting in the Claude for Manufacturing plugin. The elapsed time forms segment two of Chain 5's escape-to-RFQ metric, picking up where the `root-cause-capa` skill's segment ends. Once the buyer reports sending the package, `rfq_issued_at` goes into the sourcing record; the inbound flag is consumed and never written to. Shorter requalification lead time is not claimed, because samples, first article and PPAP need their own time. These measures belong to the `supplier-quote-request` skill.